The `operation` argument of `batch_process_pdfs`, a pypdf function in the pdf skill's REFERENCE.md (Anthropic's anthropics/skills repository), selects one of two jobs. With `'merge'`, the default, every page of each `PdfReader` is added to a single `PdfWriter` through `writer.add_page(page)`, and the result is written to `batch_merged.pdf`. With `'extract_text'`, the output of `page.extract_text()` is concatenated for each PDF and saved as UTF-8 under the same name, with `.pdf` replaced by `.txt`. Error handling is omitted from this excerpt of the merge path.

```python
writer = PdfWriter()
for pdf_file in pdf_files:
    reader = PdfReader(pdf_file)
    for page in reader.pages:
        writer.add_page(page)

with open("batch_merged.pdf", "wb") as output:
    writer.write(output)
```